A support engineer is writing an internal how-it-works note after colleagues started talking to Claude in PowerPoint. His draft says that each laptop converts the speech to text by itself, which is wrong. With dictation in Claude for M365, the feature that lets users speak their prompts, nothing is transcribed on the device. As soon as a user starts dictating, the add-in streams the audio to Anthropic's transcription service. That service is the same infrastructure that powers dictation in the Claude apps. The transcribed text then displays in the composer, the prompt box, in real time. His corrected note should also state where the feature exists: desktop Excel, PowerPoint, Word, and Outlook, for organizations on direct Claude authentication. It is absent from Office on the web and from third-party platform connections.